# Comparing `--redo` and `--check-integrations` in the ip-legal plugin

The setup skill of the `ip-legal` plugin in anthropics/claude-for-legal is invoked as `/ip-legal:cold-start-interview`. It writes the practice profile, the document recording how a lawyer's IP practice works. Its two optional flags serve different kinds of change after setup.

```
/ip-legal:cold-start-interview --redo
```

```
/ip-legal:cold-start-interview --check-integrations
```

| | `--redo` | `--check-integrations` |
|---|---|---|
| Purpose | Re-run the interview on an already-configured plugin | Re-probe integrations only |
| Typical occasion | The practice's positions have shifted, for example its enforcement posture | An MCP (a connector to an outside tool) was connected or disconnected |
| Re-interviews the lawyer? | Yes | No |
| What changes | The existing profile is overwritten | The `## Available integrations` section of the profile is updated |
| Safeguard | A diff is shown before overwriting | ✓ only after a successful MCP tool call |

The flag is not the only way to get a fresh interview. If the user explicitly asks to redo setup, the skill gives Claude the same instruction: interview again and show the diff before replacing anything.

The integration check covers five things: the IP management system, patent research, legal research, document storage and Slack. Its reporting rule is strict. Claude may mark a connector ✓ only when an MCP tool call to it actually succeeded. A connector that is configured but untested gets ⚪, along with a one-line how-to for confirming it. The skill forbids a ✓ based on `.mcp.json` declarations alone, on the grounds that it misleads users into thinking something is wired up when it isn't.